**Q: Heartbeats from my worker get denied even after I added `UpdateEnvironment`. A heartbeat is an update, right? This is Claude Managed Agents on Claude Platform on AWS.**

In AWS IAM terms it isn't. `UpdateEnvironment` authorizes `POST /v1/environments/{id}`, which changes the environment itself. Handling the environment's work items takes `ProcessEnvironmentWork`, which covers five routes:

```text
GET  /v1/environments/{id}/work/poll
POST /v1/environments/{id}/work/{work_id}
POST /v1/environments/{id}/work/{work_id}/ack
POST /v1/environments/{id}/work/{work_id}/heartbeat
POST /v1/environments/{id}/work/{work_id}/stop
```

Your worker therefore needs that action to poll for work, post to an item, acknowledge it, send heartbeats and stop it. `GetEnvironment` won't help with any of the five either, including the poll, even though the poll is a `GET`. The AWS managed policy `AnthropicSelfHostedEnvironmentAccess` includes `ProcessEnvironmentWork`.